Claude Fable 5 is, in Anthropic's description, its Mythos-class model that is safe for general use through additional safeguards. Anthropic names it on its cybersecurity solutions page alongside Claude Mythos Preview and Claude Mythos 5, whose initial access it limits to a small number of partners through Project Glasswing because of their potential for misuse in security.